The ID image and selfie from Claude identity verification are neither copied nor stored by Anthropic. When a need arises, such as reviewing an appeal, Anthropic accesses the verification records on its partner's platform. That partner, which gathers and keeps the images, is Persona (Persona Identities). Encryption in transit and at rest applies to all data that goes to or through Persona.